`anthropic.BadRequestError` is what the Anthropic Python SDK raises for a bad Claude API request, and its `e.message` attribute is the text to read. Three sibling exceptions cover other problems with the request or its credentials:

- `anthropic.AuthenticationError` means the API key is invalid.
- `anthropic.PermissionDeniedError` means the key lacks the required permissions.
- `anthropic.NotFoundError` means the model or endpoint is invalid.

```python
try:
    response = client.messages.create(...)
except anthropic.BadRequestError as e:
    print(f"Bad request: {e.message}")
except anthropic.NotFoundError:
    print("Invalid model or endpoint")
```